**One stream handler, two delivery rhythms**

Client code that renders progress from a schema-constrained Claude stream can't assume a single rhythm or a constant piece size, since that size might change. Content that shows up key by key, each with its value, is the behavior of JSON outputs, requested with `output_config.format`. A tool's input that lands either parameter by parameter or complete when the call ends is the behavior of strict tool use, turned on with `strict: true`.